**`messages` decides between takeover and restart**

`messages` controls what the second model does when a refused turn is retried with a resumption token under Resumable Messages (Claude API, beta).

| Content of `messages` | Result |
| --- | --- |
| Ends in all complete blocks of the turn, the refused response's included | The other model takes over the turn |
| Contains none of those blocks | The other model starts the turn again |

A turn in which no block completed also starts again, as there is nothing to send.